**Q: Which C# types do I need for programmatic tool calling with Claude? I have Agent Skills code lying around that uses `CodeExecutionTool20260521`, so I was going to start from that.**

The key types listed for programmatic tool calling in the Claude C# SDK are `CodeExecutionTool20260120`, `ToolResultBlockParam` and `ContentBlockParam`. Check the date suffix on the code execution class when you copy your Agent Skills code: Skills are listed with `CodeExecutionTool20260521`, while programmatic tool calling is listed with `CodeExecutionTool20260120`.

The client path carries over unchanged. Programmatic tool calling is non-beta, as Agent Skills are, so you call `client.Messages.*` and import `Anthropic.Models.Messages` for the non-beta request and response types.